A vault credential managed through the Anthropic Terraform provider can carry at most 16 key-value pairs of arbitrary string data, where each key may have up to 64 characters and each value up to 512. It can also have a human-readable name of up to 255 characters. Neither is required. On the `anthropic_beta_vault_credential` resource, the key-value map is the `metadata` argument and the name is `display_name`.

```terraform
metadata     = { environment = "production" }
display_name = "Example credential"
```